`text` blocks in a Claude API web search response can divide one answer into pieces. A plain block may come first with no citations, and the next block holds the sourced claim along with a `citations` array of `web_search_result_location` objects. Web search always has citations enabled.

```json
[
  {"text": "Based on the search results, ", "type": "text"},
  {
    "text": "Claude Shannon was born on April 30, 1916, in Petoskey, Michigan",
    "type": "text",
    "citations": [
      {
        "type": "web_search_result_location",
        "url": "https://en.wikipedia.org/wiki/Claude_Shannon",
        "title": "Claude Shannon - Wikipedia",
        "encrypted_index": "Eo8BCioIAhgBIiQyYjQ0OWJmZi1lNm..",
        "cited_text": "Claude Elwood Shannon (April 30, 1916 – February 24, 2001) was an American mathematician, electrical engineer, computer scientist, cryptographer and i..."
      }
    ]
  }
]
```